Someone who builds AI voice agents on the Synthflow platform and wants to work with them from Claude Code needs a bridge between the two. That bridge is Synthflow's hosted MCP server (MCP stands for Model Context Protocol), and the way to reach it from Claude Code is the Synthflow plugin, which appears in the Claude plugin marketplace under the name Synthflow. The listing describes the plugin as connecting Claude to the voice-agent platform through that server.